**Why self-hosting weakens a tool result as evidence**

If you host the sandbox yourself, a custom tool's result may come from code other than your approval flow. Treating that result as a person's consent would let such code unlock a risky step, so check the approval in your own code that performs the action. In Claude Managed Agents (beta), the ability to send the result extends to any code in a self-hosted sandbox that can use the worker's credential.